**How to check an ip-clause-review memo before delivery**

The ip-clause-review skill in Anthropic's claude-for-legal ip-legal plugin produces a memo of per-clause findings on an agreement's IP terms. Before delivering it, Claude runs seven quality checks. Several depend on the practice profile, the file at `~/.claude/plugins/config/claude-for-legal/ip-legal/CLAUDE.md` that the plugin's cold-start interview writes.

1. Confirm that the practice profile was loaded, and that the memo's jurisdiction note reflects what the profile contains.
2. Confirm that the assignment gap check came first when the document is an employment, consulting, SOW (statement of work) or work-for-hire agreement.
3. Look at each issue marked 🔴 or 🟠, the two most severe of the memo's four ratings, and make sure it carries specific replacement language.
4. Verify that the clauses were checked for consistency against one another. A clause-by-clause reading alone does not pass. One such question is whether the indemnity covers what the warranty promises.
5. Check that citations have source tags, the bracketed labels that show where each came from, and that no `verify` tag was stripped. Examples are `[web search — verify]` and `[model knowledge — verify]`.
6. Find the approver's name. The memo identifies that person according to the practice profile, and a bare "escalate to legal" fails the check.
7. Make sure the output is marked with the work-product header, which comes from the profile's `## Outputs` section and differs by user role.